Zapier for Home Services is a Claude marketplace plugin whose listing shows six named components under "What's included": `appointment-reminders`, `estimate-follow-up`, `google-reviews`, `home-services-setup`, `job-lookup` and `new-lead-intake`. Set apart from those six is one more item, `SessionStart`, which the listing describes as running when a session starts. The components cover the office side of a home service business.